A Claude Code session held 30 days before a pull request was merged doesn't count toward that pull request, and neither does one held 3 days after the merge. A session 10 days before the merge date can count. The reason is the time window rule of PR attribution in Claude Code analytics: eligible sessions run from 21 days before through 2 days after the merge date. The rule applies to contribution metrics, a public beta for Team and Enterprise plans.